The tl;dv connector for Claude, which reads calls captured by the tl;dv meeting recorder, has four suggested uses in its listing for sales and customer-facing work. One is reviewing sales calls, illustrated by "What objections came up across our discovery calls this quarter?" Another is tracking which customers requested a feature, as in "Which customers asked for SSO in the last 60 days?" The listing also proposes summarizing every call in a deal from first touch onward and pulling themes from user interviews.